A manufacturer runs maintenance-report agents on Azure Kubernetes Service (AKS) and hopes to cut their internet access. Its cluster uses Calico for network policy.

Self-hosted Claude Managed Agents on AKS needs a node pool with Pod Sandboxing, labeled `cma.anthropic.com/sandbox-node=true` and tainted `cma.anthropic.com/sandbox-node=true:NoSchedule`. The network policy engine, `cilium`, `calico` or `azure`, is named in `aks.networkPolicy`.

Egress mode governs what sandboxes can reach. On AKS, the `closed` and `gateway` modes need the `cilium` engine, LocalDNS (a DNS proxy on each node) turned off, and extra setup described in the release archive's documentation. With Calico, the manufacturer keeps `publicInternet`, so `cma-values.yaml` includes:

```yaml
platform: aks
aks:
  networkPolicy: calico
egress:
  mode: publicInternet
```

Blocking internet access would first require `cilium`. The team should test the chart on its cluster before agents do real work there.